**The advisor tool (beta) in the Anthropic Java SDK**

The advisor tool was added to the Anthropic Java SDK as a beta feature on 2026-04-09. Two releases from that date record the addition: version 2.23.0 and version 2.24.0. In 2.23.0 it was the only new feature, while 2.24.0 listed it next to the Vertex EU region.